**Q: Honestly, I'm not much of a programmer. I mostly fix docs, sort through issues and help out in the community. Does that cap how far I can go in the MCP project?**

It doesn't. The Model Context Protocol Contributor Ladder weighs seven kinds of work equally: code, specification text, documentation, triage, security work, community work and moderation. That equal weighting holds for every role on the ladder, so your documentation fixes, issue triage and community help count toward Member or Maintainer just as code would. A documentation area is even one of the named things a Maintainer can own. You still have to satisfy each role's own requirements, sponsorship and minimum time, and advancement remains discretionary.